`${CLAUDE_PLUGIN_ROOT}/vendor/tool/run.sh`, written in a hook command, is an example of a fully spelled-out path into a git submodule. For a Claude Code plugin at the marketplace root, a path like this fixes missing submodule files after install, because Claude Code can read it in the plugin's configuration or files, unlike a path that a script builds while it runs. Once Claude Code sees such a path, it fetches every submodule in the repository for that plugin.